The parent organization of a Claude Enterprise tenant, of which there is one, centralizes identity, SSO and SCIM for each workload organization under it. Those workload organizations are its linked organizations. The parent holds no workloads, no Claude API keys and no Admin API keys, and it is not shown in Claude Console (`platform.claude.com`). Compliance Access Keys for the Compliance API are created in claude.ai **Organization settings**, not in Claude Console.